`CLAUDE_RUNNER_ALIVE_EVERY_MS` is an environment variable that the runner in a Claude Code self-hosted environment (public beta, Team and Enterprise plans) sets for the child, the Claude Code process that runs a session. Its value is the interval, in milliseconds, at which the child reports that it's alive when a turn starts before the child initializes. Both runner and child need v2.1.309 or later. A wrapper script, which the runner starts in place of the Claude Code binary, has to copy the variable across if it rebuilds the child's environment. Otherwise the runner can release the session during that turn and log `no child output for <n> — releasing`.